`create_sprite`, `destroy_sprite` and `list_sprites` are the lifecycle tools of the Sprites MCP server, which comes with the Sprites plugin in the Claude marketplace. Their names refer to creating a sprite, destroying one and listing them. A sprite, in the listing's terms, is a persistent Linux computer that acts as a hardware-isolated execution environment for arbitrary code.

```
create_sprite
destroy_sprite
list_sprites
```